**Imported project folder (Claude Desktop on 3P)**

The folder that an import puts on a project in Claude Desktop on third-party (3P) is not readable in Chat at first. Claude Desktop on 3P is the desktop app running with an organization's own inference provider, and its import copies in claude.ai conversations and projects. To let Claude read the folder in Chat, you add it to the project again yourself. This is done once for each imported project. Even after that, an administrator can restrict which folders Claude reads.